### A poller stuck for hours with no exception raised

Picture a home-grown Python script fetching Claude Managed Agents events over raw HTTP. Data arrives very slowly but never quite stops, and the call neither finishes nor fails. The timeout it configured measures the wait for the next piece of data, and each byte resets that wait, so the limit is never reached. This per-chunk behavior applies to both `timeout=(5, 60)` in `requests` and `httpx.Timeout(120)` in `httpx`. A real cap takes `time.monotonic()` checks at the loop level or `asyncio.wait_for()`.